# Worked example: tracing who pays in Claude Code 2.1.319

Priya and Tomás both use Claude Code 2.1.319 behind their company's Claude apps gateway. A third developer, Lena, signs in with claude.ai. Each meets a different billing change from that release.

**Priya has no spend limit.** She runs `/usage` and sees her spend for today, this week and this month. Those three figures were added in 2.1.319 for developers behind a gateway who have no spend limit. They appear only when the gateway itself runs version 2.1.319 or later.

**Tomás belongs to two groups.** Each group has a pooled budget, so the operator needs a way to say which one pays first. The release gave the gateway two settings for that purpose, `admin.pooled_conflict_rule` and `admin.pooled_priority_order`. When Tomás later reaches a spend limit, the error uses the wording that 2.1.319 introduced:

```
spend limit reached · resets Dec 1
```

If the operator has set `admin.blocked_message`, that text follows. On the operator's side, a gateway warning about a failed upstream call now identifies the upstream and not only its provider.

**Lena's claude.ai login ends.** She had also signed in with `ant auth login`, and Claude Code continues on that sign-in, which bills usage to her Claude Console organization. Version 2.1.319 added a warning for this switch. It also added a line at startup that names the Claude Console organization being billed, shown in a case where Claude Code uses the `ant auth login` sign-in.